**Adding trace context by hand to raw HTTP requests to the Claude API**

*We have an in-house TypeScript HTTP wrapper for Claude and no plans to adopt `@anthropic-ai/sdk`. How does our OpenTelemetry trace reach the API?*

Your wrapper has to carry it. Without the Anthropic SDK, whether you use raw HTTP or some other client, your own code puts the active span's trace context into the request headers. Create a W3C trace context propagator and call `inject` with the active context, the headers and the default setter:

```typescript
new W3CTraceContextPropagator().inject(context.active(), headers, defaultTextMapSetter);
```

In that line, `headers` stands for the headers of the request you are about to send. The names come from two packages, `@opentelemetry/core` and `@opentelemetry/api`. Run it while your span is active.